**Missing data compared: five cases in S&P Global's IB/M&A tear sheet**

The tear-sheet skill in S&P Global's partner-built plugin (GitHub repository anthropics/financial-services) fills company profiles with data from S&P Capital IQ. Its Investment Banking / M&A reference prescribes a different response to each kind of gap.

| What is missing | Required response |
|---|---|
| Peer multiples | Show the company's own multiples and list selected peer names below the Trading Comps table |
| One deal's value | Write "Undisclosed" |
| Comparable sector deals | Write "Comparable transaction data not available from data source." |
| Ownership data | Omit the Ownership Snapshot entirely, without placeholders |
| Executive data | Never include a Management Team table |

Each response has conditions. The peer fallback applies only after peer queries have been tried, using either the user's comps (comparable companies, one column each) or 3-5 public peers found through the competitors tool. A company-only table is otherwise deemed incomplete for banking use, and private companies get no Trading Comps at all.

"Undisclosed" is reserved for deals where the M&A tools genuinely return nothing. Any value they do return must be shown, and hiding it behind that label counts as a data integrity violation.

For sector deals, searched by specific industry and any user-specified comps, inventing precedent multiples to fill the EV/Rev and EV/EBITDA columns is prohibited.

Ownership is conditional: when data arrives, the sheet lists the top 3-5 institutional holders by percentage, aggregate insider ownership and, for private-equity-backed firms, the sponsor, acquisition year and stake. The management ban is unconditional, because no S&P Global tool returns executive data (Data Integrity Rule 10) and names from training data will be stale.